**Where to set `askUserQuestionTimeout`**

The Claude Code setting `askUserQuestionTimeout`, which lets an unanswered `AskUserQuestion` dialog auto-continue after idle time, has user or managed scope. User settings live in `~/.claude/settings.json`, and managed settings are what your organization deploys. In `/config`, the key appears as **Question auto-continue timeout**, and changing that row writes the key to user settings. Claude Code hides the row while managed settings or the `--settings` flag set the key.